When attachment processing is on, Claude Code expands a file mentioned with `@` syntax into that file's content. If you would prefer those mentions to be sent exactly as the text you typed, with no expansion, turn attachment processing off. The environment variable for this is `CLAUDE_CODE_DISABLE_ATTACHMENTS`, and the value to give it is `1`. Be careful where you define it: a copy placed in project or local settings is ignored and has no effect.